`mcp_servers`, `tools` and `betas` are the three arguments that set up an MCP connector (beta) chart request in the Anthropic Python SDK. The first points at a Model Context Protocol (MCP) server that can draw charts, the second holds a toolset whose `mcp_server_name` equals the server's `name`, and the third enables images. Use a trusted server, since its images reach Claude before code can inspect them.

```python
import anthropic

client = anthropic.Anthropic()
response = client.beta.messages.create(
    model="claude-opus-5-6",
    max_tokens=4096,
    messages=[{"role": "user", "content": "Plot support tickets by month."}],
    mcp_servers=[{
        "type": "url",
        "url": "https://example-server.modelcontextprotocol.io/sse",
        "name": "example-mcp",
        "authorization_token": "YOUR_TOKEN",
    }],
    tools=[{"type": "mcp_toolset", "mcp_server_name": "example-mcp"}],
    betas=["mcp-client-2026-11-21"],
)
```